**Maintainer's conventions for `chatbot.py` in a Claude support app**

These conventions describe Anthropic's customer support chatbot example, written with the Anthropic Python SDK.

**1. SDK use stays inside `ChatBot`.** The class wraps all interaction with the SDK. Its two main methods are `generate_message`, which calls the Claude API, and `process_user_input`, which handles each incoming customer message.

**2. One method makes every request.** First calls and follow-up calls after a tool result both use `generate_message`, and both are invoked identically:

```python
self.generate_message(
    messages=self.session_state.messages,
    max_tokens=2048,
)
```

The method adds `model=MODEL`, `system=IDENTITY` and `tools=TOOLS`, which are the model name, system prompt and tool definitions. The complete history is sent each time, and the tool list is included even when a tool has just run.

**3. Assistant history entries come in two forms.** When Claude requests a tool, the entry's `content` is the full `response_message.content` list. When Claude answers the customer, `content` is the string `response_text`, taken from the first text block. Code that reads the history must expect both. The example's Streamlit interface displays a message only if `isinstance(message["content"], str)`.

**4. API failures are returned, and unusable responses are raised.** `generate_message` wraps `messages.create` in a `try` block:

```python
except Exception as e:
    return {"error": str(e)}
```

`process_user_input` checks for that key after each call and returns `f"An error occurred: {response_message['error']}"` or the follow-up equivalent. A response that arrives but offers no text block to return is treated differently:

```python
raise Exception("An error occurred: Unexpected response type")
```

A caller therefore sees the first kind of failure as an ordinary string and the second as an exception.